**Our connector got listed on claude.ai last week. Does Claude start creating accounts for new users automatically?**

**Answer:** No. Sign-up from your connector, where a dialog box in Claude offers **Continue with Claude** to people adding your connector, starts out off for every listing. It appears only after you ask Anthropic to turn it on, and Anthropic reviews the connector before doing so.

Plan around its status, too. The feature belongs to Signing in with Claude, a Beta Service: prerelease software provided under your agreement with Anthropic, such as the Commercial Terms of Service, and the Service Specific Terms. Endpoints, parameters and behavior can change during the beta, and it might not be suitable for production use.